Reaching customers, coordinating with people and running calls end to end are three things that a Claude marketplace listing says agents can do once voice and messaging become a first-class channel for both communication and identity. The listing credits that outcome to a design built for two-way conversation rather than one-way alerts. These claims come from AgentPhone, the connector that gives AI agents their own phone line.